**I'm new to plugins and still getting my head around them. We already use Embat, so what's the idea behind having an Embat plugin in Claude at all?**

The Embat listing in the Claude marketplace states the aim in one line: "Make your treasury management system a native part of your AI workflow, without leaving the conversation." Embat is the treasury management system in that sentence. The idea, as the listing presents it, is that a question about cash, debt, payments, or accounting can be asked in the Claude conversation you already have open. You phrase it in plain language, and the listing says the reply draws on your real Embat numbers, limited to what your permissions already let you see.